**Up to 50 turns of investigation**

Fifty turns is the upper bound on the work a hook's subagent does in Claude Code before it hands back a structured `{ "ok": true/false }` decision. During those turns it can use tools such as Read, Grep, and Glob to examine the project. It starts from two inputs: the prompt written in the hook configuration and the JSON input for the event that fired. This is how an agent hook works, the experimental handler type selected with `"type": "agent"`.